**My `ant --debug` trace didn't end up in the file I redirected to. Why?**

*I ran `ant --debug models list > out.txt`, but the HTTP trace isn't in the file.*

The `ant` CLI for the Claude API writes `--debug` output to standard error (stderr), and the shell's `>` operator redirects only standard output. To save the trace of the HTTP request and response, redirect stderr with `2>`:

```bash
ant --debug models list > out.txt 2> debug.txt
```

After this command, `debug.txt` holds the request and response headers and bodies that `--debug` printed. The same applies in scripts: look for the debug trace on stderr, not on stdout.